"Test setup says that Anthropic could not assume the verify role" is an entry in Troubleshooting for customer-owned storage, the Enterprise Frontier Safeguards (beta) feature that keeps Sealed Safety Data in your own bucket. It's the entry to read if you already ran an earlier Amazon S3 setup file that creates IAM roles with fixed names. **Test setup** is the check in the Claude Console's **Connect storage** dialog, whose current file creates seven roles. A fixed-name setup that already passed that check should be left unchanged.